Elena runs IT for a small game studio with one well-equipped development VM. She wants everyone's Claude Desktop coding sessions to happen there, without sending each new hire the hostname to type in by hand.

Three keys in Claude Code's `managed-settings.json`, deployed to each user's computer, cover this together:

```json
{
  "disableDesktopLocalSessions": true,
  "sshConfigs": [
    {
      "id": "shared-dev-vm",
      "name": "Shared Dev VM",
      "sshHost": "dev.example.com"
    }
  ],
  "sshHostAllowlist": ["dev.example.com"]
}
```

`disableDesktopLocalSessions` turns off sessions on the user's own computer and requires Claude Desktop v1.37937.0 or later. `sshConfigs` gives everyone the saved SSH connection. `sshHostAllowlist` limits Desktop's SSH sessions to that host, which matters because a deployed connection alone doesn't stop users from adding others. This setup is for users who sign in with a Claude account. If a computer has an MDM policy for Claude Code, Elena puts the keys in that policy. The Claude Code CLI isn't restricted by these keys.